The per-invocation `agents.create()` call is an anti-pattern in Claude Managed Agents (beta). In the Python SDK, with arguments elided, it looks like this:

```python
# Anti-pattern: both calls run on every invocation
agent = client.beta.agents.create(model=..., system=..., tools=...)
session = client.beta.sessions.create(agent=agent.id)
```

Three costs follow. Orphaned agents accumulate, each run pays the create latency for nothing, and versioning is defeated, since iteration, rollback and A/B testing rely on one agent reused across runs. The agent should be created once and its ID stored.